**Surely any Claude artifact can be installed as an app? My Slides deck won't.**

Some kinds are excluded. At the launch of the Install as app beta in Claude Desktop, these can't be installed:

- Artifacts made from a template, such as Docs, Slides, or Sheets
- Legacy artifacts
- Live artifacts from Claude Cowork

A deck made from the Slides template falls in the first group.

A separate launch limitation applies to apps that do install. It concerns computer use, where Claude uses your computer: on macOS, Claude can see an installed app, but it can't click or type in it.